**Relabeling without hunting for the password**

Ingrid took over a publishing house's automation last month. She wants clearer labels on the stored service logins, but a colleague holds the passwords and is on leave. She assumes that the tidy-up has to wait.

It doesn't. The logins are Claude Tag Bundle credentials, secrets that a Bundle holds for outside services. With the Claude API's beta Update Bundle Credential endpoint, a rename needs only this body:

```json
{"display_name": "Internal billing API"}
```

A field left out is unchanged, so `allowed_hosts`, `auth` and `path_prefixes` stay as they were, and no secret is resent.

The secret becomes mandatory in two cases: when the update lets the credential match requests that it did not match before, and when it changes a setting in `auth`. Ingrid can do the renames today, unless a credential's `read_only` is true; that kind is changed in claude.ai.